Suppose a job syncs cost codes from a finance system to claude.ai projects using a stored list of project IDs. If someone has since deleted one of those projects, the request for it fails with `404`. An ID from a different organization's project fails with `404` as well. Both outcomes are the defined behavior of the project tag endpoints in the Admin API, the beta interface through which eligible Claude Enterprise organizations read and set the labels that group their usage and cost.